Microsoft Foundry lists one API for Claude's web domain restrictions, the Messages API, with Available status for all models. Managed Agents does not appear for this feature on Foundry. A developer on this platform therefore sets `allowed_domains` (the only hosts the tool can reach) or `blocked_domains` (hosts it can never reach) on the `web_search` or `web_fetch` tool in the Messages API request.